**Code review: web fetch beside a code runner (Claude Messages API)**

The pull request adds a client-side `run_code` tool next to the web fetch tool, which lets Claude retrieve URLs that have already appeared in the conversation:

```json
{ "type": "web_fetch_20260318", "name": "web_fetch" }
```

**Comment 1.** With this definition, every client-side tool result counts as a place a URL may come from, even when it echoes text Claude produced. Since `run_code` returns whatever Claude's code prints, any URL placed in that code becomes fetchable. The optional `url_sources` parameter addresses this. It has three keys, `user_input`, `client_tool_results` and `server_tool_results`, and each defaults to `{"type": "all"}`. It works with `web_fetch_20250910`, `web_fetch_20260209`, `web_fetch_20260309` and `web_fetch_20260318`. Suggested change:

```json
{
  "tools": [
    {
      "type": "web_fetch_20260318",
      "name": "web_fetch",
      "url_sources": {
        "client_tool_results": {
          "type": "except",
          "tools": [{ "type": "tool_reference", "name": "run_code" }]
        }
      }
    },
    {
      "name": "run_code",
      "description": "Run Python code and return its output",
      "input_schema": {
        "type": "object",
        "properties": { "code": { "type": "string" } },
        "required": ["code"]
      }
    }
  ]
}
```

**Comment 2.** Each `tool_reference` name has to match a tool in the request's `tools` array: a client tool under `client_tool_results`, a server tool under `server_tool_results`. If `run_code` is renamed and the filter is not, the request fails with an error.

**Comment 3.** An `"except"` filter admits any tool added to `tools` later, while an `"only"` filter does not. Other client tools can also hand back Claude's text, for instance in an error message that quotes their input. If no client tool needs to supply links, set `client_tool_results` to `{"type": "none"}`, which excludes all of them.